An online bike shop runs its sales assistant on two pools of workers, each set up with an API key from a different workspace. Follow-up messages fail with a 404 about half the time, whenever the load balancer sends them to the other pool.

The assistant uses message threads, the beta Claude Messages API feature that keeps a conversation on the server between requests. Continuing a thread from a different organization, workspace, user or service account than the one that created it returns `thread_not_found`, and the error doesn't state that cause.

The shop should use the same API key and workspace for all requests of a thread, either by giving both pools the same key or by routing each conversation to the pool where it began. On Claude Platform on AWS, the matching rule is to use the same IAM role or user throughout the thread.